`pypdf` is the Python package that the Claude Cookbook guide "Summarization with Claude" (August 7, 2024) uses to extract text from a PDF before summarizing it with Claude. The file is opened in binary mode, passed to `pypdf.PdfReader`, and read page by page, with a newline added after each page's text:

```python
import pypdf

def extract_text_from_pdf(pdf_path):
    with open(pdf_path, "rb") as file:
        reader = pypdf.PdfReader(file)
        text = ""
        for page in reader.pages:
            text += page.extract_text() + "\n"
    return text
```